**Recipe: save an image that code execution produced (Python SDK)**

*Use this when* a Messages request to the Claude API ran the code execution tool or a skill, and the run created an image, for example a floor-plan sketch, that you want on disk.

**Step 1: find the identifier.** Open the Messages response from the request that made the image. Its `bash_code_execution_tool_result` content block holds the `file_id` of the generated file.

**Step 2: confirm that the file can be downloaded.** The Files API serves content only for outputs of skills or the code execution tool. Those files show `"downloadable": true` in their metadata:

```python
file = client.files.retrieve_metadata(file_id)
print(file)
```

The measurements you uploaded as input do not qualify, since uploaded files cannot be fetched back.

**Step 3: download and write.**

```python
file_content = client.files.download(file_id)

file_content.write_to_file("floor_plan.png")
```

**What comes with the file.** On the Claude API, supported image, video and audio files that Claude produces with the code execution tool arrive with signed C2PA Content Credentials. Files created by skills are included.

**Caution about the identifier.** Take `file_id` from the response your own code received. Files are scoped to a workspace, not to an end user, conversation or session, so any request in the same workspace can reference them. If a browser or some other untrusted party could supply the ID for Step 3, it could name another file in that workspace. Never accept file IDs from untrusted sources.